**Glossary: terms that come up with interleaved thinking on Claude Platform**

**Interleaved thinking.** Reasoning that Claude performs after a tool returns and before it makes another call or gives its answer.

**Adaptive thinking.** The thinking mode that includes interleaved thinking, in which Claude decides whether a result deserves more thought. On the Messages API, interleaving is on by default. In Managed Agents it is always on, because that product sets adaptive thinking itself.

**Extended thinking.** A deprecated thinking mode. Interleaving under it requires a beta.

**`interleaved-thinking-2025-05-14`.** The Messages API beta header for Claude Opus 4.5 and Claude Haiku 4.5. These two models think between tool calls only if the request combines this header with the deprecated extended thinking; either one alone is not enough.

**Available versus Beta.** The two statuses that a model can have for this feature. The Haiku family shows both: Claude Haiku 5.5 is Available, whereas Claude Haiku 4.5 is Beta and depends on extended thinking. That split is the same for the Messages API on the Claude API, Amazon Bedrock, Amazon Bedrock (bedrock-runtime), Claude Platform on AWS and Claude Models on Google Cloud (Anthropic managed).

**Zero data retention (ZDR).** A data-handling arrangement for which interleaved thinking is eligible. Restrictions apply to Covered Models.

**HIPAA readiness.** A second data-handling category. Interleaved thinking is eligible for it as well. The applicable endpoint for both categories is `/v1/messages`.